`shared.vocabulary`, `shared.misconceptions` and `shared.look_fors` are three fields in `lesson.json`, the file into which the `k12-lesson-plan-creation` skill maps lesson content. The skill is published in Anthropic's anthropics/k12-teacher-skills repository. Its science mapping in `references/science.md` names these fields and says that they follow the schema given in `references/lesson-json.md`.